Logging the size of each streamed reply is a two-step job with the Claude API Rust SDK. First the program obtains the accumulated message, which is the complete message that a stream opened with `accumulate()` builds. It does so with `stream.final_message().await?`. Then it reads the output token count from that message through the field `message.usage.output_tokens`.

```rust
let mut stream = client.messages().create_stream(params).accumulate().await?;
let message = stream.final_message().await?;
println!("\n{} output tokens", message.usage.output_tokens);
```